**Where to find rows, freshness and paging in a Claude API cost report**

Code that parses a 200 response from the Claude API's beta cost endpoint needs three kinds of information: the rows, how current they are, and whether more remain. Get Cost By Dimension (`GET /v1/organizations/analytics/cost`) puts the rows in the array `data`, the export timestamp in `data_refreshed_at`, and the paging state in `has_more` and `next_page`. Those four names make up the top level of the body, shown here with the rows omitted:

```json
{
  "data": [],
  "data_refreshed_at": "2026-10-01T04:02:11Z",
  "has_more": true,
  "next_page": "next_page"
}
```